A small engineering team at a logistics startup wants to ship an AI agent that handles shipment questions. Their lead, Priya, looks at the sprint board and finds most of the tickets are plumbing: setting up secure infrastructure, keeping track of the agent's state, deciding what it is allowed to do, and rewriting the loop that drives it whenever a newer model arrives.

Anthropic offers Managed Agents, on the Claude Platform, for this situation. In its description of a Code w/ Claude 2026 session, Anthropic says that building agents used to mean spending development cycles on secure infrastructure, state management, permissioning, and reworking agent loops for every model upgrade. According to Anthropic, Managed Agents now handles that layer for developers. The four kinds of work on Priya's board match the four items that Anthropic names as the layer Managed Agents takes over.